**I thought removing a model could never move work out of its region**

*I'm about to drop an old `eu.anthropic.` model from `inferenceModels` in Claude Desktop on third-party (3P). Existing chats will only ever land on another `eu.anthropic.` ID, right?*

Not necessarily. A matching ID is a preference in this case, not a guarantee. In Claude Desktop 20.10192.0 or later, when a model leaves the list, the app favors a replacement whose region or route parts (the pieces around the model's name, like `eu.anthropic.`) are the same. It may also pick an ID that shares those parts with the first entry in your list. If your first entry is a `us.anthropic.` ID, the chats can therefore end up on a `us.anthropic.` model. Listing only IDs for one region prevents that.